Minutes after sending a large group of product translations to the Claude API, Dario notices that he pasted the wrong target language into every prompt. The job is still running, and he wants to stop it.

A Claude Message Batch can be canceled any time before processing ends, so he still has the option. He puts his batch's ID into this call:

```
POST /v1/messages/batches/{message_batch_id}/cancel
```

Cancellation is not necessarily instant. Once it is initiated, the batch enters a `canceling` state, and during that state the system may complete any in-progress, non-interruptible requests before it finalizes the cancellation. Dario should therefore allow for some of his mistaken translations finishing anyway. Had he waited until processing ended, the window for canceling would have closed.